Someone halfway through linking their Claude organization to an app can always check which app is asking, because its name is on the screen in front of them. They can also stop from wherever they are, even on the final review screen. The approval page for Linked billing, a beta feature of the Claude API, puts the app's name and a **Cancel** button on every one of its screens.